Monitor is a Claude Code tool that starts a command in the background and feeds each line the command outputs back to Claude. Because the lines reach Claude while the command is running, Claude can follow output that changes over time. Anthropic's changelog describes it as "the tool that lets Claude watch logs and status as they change."